Up to 100,000 input messages fit in one request to the beta Claude Messages API. They can be as few as a lone `user` message, or they can record a longer exchange between `user` and `assistant`. Each one has to be an object that states its `role` and its `content`. This conversation history is sent to `POST /v1/messages` in the `messages` parameter, as in this three-turn value:

```json
[
  {"role": "user", "content": "Hello there."},
  {"role": "assistant", "content": "Hi, I'm Claude. How can I help you?"},
  {"role": "user", "content": "Can you explain LLMs in plain English?"}
]
```